The `claude_proj_` ID identifies a Claude Enterprise project in the beta Admin API's project tag calls; it is not the ID in the project's URL. Projects on the new version of projects are the exception and use the `chan_` ID from the URL. This call lists IDs:

```
GET /v1/organizations/analytics/apps/chat/projects?date=YYYY-MM-DD
```

The date must be at least one day old, and only projects with chat activity on that date are returned. The call requires the Analytics API to be turned on and the `read:analytics` scope on the key.